Chat, commands, recording, live transcription, live streaming, subsessions, whiteboard, broadcast streaming, RTMS (real-time media streams) and logging each have their own object in the Zoom Video SDK for Web. The getters are `getChatClient`, `getCommandClient`, `getRecordingClient`, `getLiveTranscriptionClient`, `getLiveStreamClient`, `getSubsessionClient`, `getWhiteboardClient`, `getBroadcastStreamingClient`, `getRealTimeMediaStreamsClient` and `getLoggerClient`, the last taking optional options. The command getter's return type is named `CommandChannel`. All ten are methods on the singleton `VideoClient`.

```typescript
const chat = client.getChatClient();                 // ChatClient
const commands = client.getCommandClient();          // CommandChannel
const rtms = client.getRealTimeMediaStreamsClient(); // RTMS client
```